Two permission names appear in a failure message at an escape-room franchise, and the developer of its Claude usage viewer drafts a request for both, believing each is mandatory.

One is enough. In a Compliance API 403 message, the label shows what kind of endpoint answered. `Needed one of:` comes from a read endpoint, and any single scope on that list satisfies it:

```text
Missing required scopes. Got: ['read:compliance_activities'] Needed one of: ['read:compliance_user_data', 'read:org_audit']
```

`Needed:` comes from a delete endpoint, which requires the scope that it names.

The read list also offers `read:org_audit`. That audit scope is read-only and covers every Compliance API read endpoint, which explains why it appears next to the endpoint's own scope. These labels help a person diagnose the failure. Code should match on the status and on `error.type` (`permission_error`), since messages might be reworded.